**An attestation timestamped this morning never reached our SIEM, though our Compliance API connector logged no errors. It saves its position and asks for anything newer. Where did the event go?**

It most likely became queryable after your connector had moved past its timestamp. The Compliance API Activity Feed usually indexes within 1 minute, but any Security posture activity (type `org_security_control_attestation_updated`) can surface later than that, with a `created_at` already in the past. A saved cursor or an advancing `created_at.gte` asks only for what comes after your position, so that activity is never returned, on this run or any later one. Replace the forward-only read with a fixed look-back: read the last 4 hours on every run, and skip each activity whose `id` you already stored.